**Why Claude's typing on a website was blocked outside Auto mode**

A write action on an external page, such as Claude typing, can be blocked in Claude Desktop's Browser pane even though the Code tab session is in a permission mode other than Auto. After repeated blocks, a flagged action needs your approval instead. What matters is whether auto mode is available for the session, because the review then covers all permission modes. In Bypass permissions mode, Claude Code can skip it from v2.1.345 onward. The review is performed by auto mode's safety classifiers.